**`browser_state` blocks in Claude browser use results**

`browser_state` is a content block type that can appear in a `tool_result` answering a member tool of the browser use toolset on the Claude API. How it appears depends on the member. Most browser use results consist of `text` and `image` blocks and may include one `browser_state` block in addition. The tab-management members differ: their `tool_result` content is the `browser_state` block alone, with no text or image beside it.